**How much does revoking a single credential remove?**

In most cases it removes the entire connection. Under Claude Platform OAuth (beta), handing over one refresh token or access token shuts down the connection behind it and invalidates its other tokens too. The answer changes for customers who approved the deprecated `org:billing_attribution` scope: revoking an access token from such a connection ends that token and nothing else, so the app has to send `user_profile_id` or `connection_id` to close it. The parameter with this behavior is `token`, at the revocation endpoint.